`data_refreshed_at` is a timestamp included in cost and usage responses from the Claude Enterprise Analytics API. Data after that time is incomplete, and earlier data might be incomplete too. The timestamp matters when a request omits `ending_at`, the end of the date range. In that case `ending_at` defaults to the earlier of two moments: the current time, or 31 days after `starting_at`. The resulting range can extend past `data_refreshed_at`.